While reviewing a colleague's code for a podcast studio's meeting bot, a junior programmer sees a silence command aimed at person number zero. She assumes it is a placeholder someone forgot to fill in and almost flags it as a bug.

It is most likely intentional. The Windows Meeting SDK guide in the partner-built Zoom plugin, published in Anthropic's knowledge-work-plugins repository, lists a common pattern: a user ID of 0 often means "self". With `audioCtrl` as the meeting's `IMeetingAudioController`, the first argument decides who is muted:

```cpp
audioCtrl->MuteAudio(0, true);      // Mute self
audioCtrl->MuteAudio(userId, true); // Mute specific user
```

Her colleague's line therefore mutes the bot itself, and silencing a particular guest would take that guest's ID instead. The guide's wording is "often", not "always", so she should not assume that 0 carries this meaning in every SDK method.